`thinking: {type: "enabled", budget_tokens: N}` turns on extended thinking in a Claude API request, and `N` has to be smaller than `max_tokens`. When `budget_tokens` >= `max_tokens`, the API returns a 400. This pairing passes the check:

```json
{
  "max_tokens": 4096,
  "thinking": {"type": "enabled", "budget_tokens": 2048}
}
```

Claude Opus 5.6, Sonnet 5.6, Opus 5.5, Opus 5, Fable 5/5.1/5.2, Opus 4.8 and Opus 4.7 have removed this form entirely. They return 400 for it and use `thinking: {type: "adaptive"}` instead.